Whether a multiagent capability is on or off is represented in the Anthropic Terraform provider's `anthropic_beta_agents` data source by two read-only nested attributes, named `enabled` and `disabled`. This pair appears under each of the `advisor`, `subagents` and `workflows` settings of `items.multiagent.multiagent_20261001`. No further attributes are listed inside any of the three `disabled` schemas, whose paths are:

```text
items.multiagent.multiagent_20261001.advisor.disabled
items.multiagent.multiagent_20261001.subagents.disabled
items.multiagent.multiagent_20261001.workflows.disabled
```